**Q: In the Zoom plugin's sample error handler, 200 and 201 must be the success cases, right? Those are the usual OK and Created numbers.**

No. In the `getUserFriendlyError` example from the partner-built Zoom plugin (anthropics/knowledge-work-plugins), the keys are Zoom error codes from the response body, not HTTP statuses. Code 201 maps to "Your session has expired. Please sign in again." and code 200 maps to "Too many requests. Please try again in a few moments." A third entry, code 4700, maps to "Permission denied. Please contact your administrator." The relevant part of the lookup object reads:

```javascript
const errorMap = {
  201: 'Your session has expired. Please sign in again.',
  4700: 'Permission denied. Please contact your administrator.',
  200: 'Too many requests. Please try again in a few moments.'
};
```

The plugin's error table lists Zoom code 200 for both 429 rate limits and 401 invalid credentials.